**Users (30d) column**

**Users (30d)** is a column on the **Inventory** tab, or the **Plugins** page, in **Organization settings** for Claude Team and Enterprise organizations. For each plugin or skill it shows the number of distinct people in the organization who used that item in the last 30 days. A dash in the column means there's no data for the item. It doesn't mean that nobody used it.